`--check-integrations` is a flag on the cold-start interview command of the `product-legal` plugin in Anthropic's anthropics/claude-for-legal repository:

```
/product-legal:cold-start-interview --check-integrations
```

It re-runs the integration availability check for the launch tracker, document storage and Slack, then updates the `## Available integrations` section of `~/.claude/plugins/config/claude-for-legal/product-legal/CLAUDE.md`. It does not re-interview the user. The flag is meant for use after an MCP has been connected or disconnected.